`data/tls.crt` is the stored server certificate that you verify on Docker Compose while replacing the certificate authority (CA) of a Claude Enterprise MCP tunnel. For a CA that setup created, run this in the deployment directory:

```bash
sudo openssl verify -no-CApath -no-CAstore -CAfile data/ca.crt data/tls.crt
```

For a CA that you supplied with its key, stay on the host where setup ran, go to the directory holding the new `ca.crt`, and replace `/path/to/mcp-tunnel` with the deployment directory:

```bash
sudo cat /path/to/mcp-tunnel/data/tls.crt | openssl verify -no-CApath -no-CAstore -CAfile ca.crt
```

Revoke nothing unless the output is `OK`.